A homework-help site on the Claude API has screened its mixes of model, effort and thinking on a sample of tasks, and six remain. The lead wants to crown one and move on to testing other speed changes.

In a measured latency search, these surviving configurations first get the full eval. Three kinds are then carried forward: the best within the cost limit per task, the best at no more than today's cost where that is a different one, and every configuration tied with either.

Configurations are tied when the team's preset test for a difference in seconds can't separate them. Keeping several matters because a change measured on one model is only an estimate on another, and later combinations of changes run on each configuration carried forward.